**New pods stuck mid-upgrade, old ones healthy: how much time do I have?**

*We run a Claude Enterprise MCP tunnel on Kubernetes with Helm. After an upgrade, the new pods never came up, but the previous ones look fine. I figured they'd carry us indefinitely.*

They won't. The old pods go on serving only until they restart, so a stalled Helm rollout should be corrected right away.

Start with one of the new pods, because its status decides the fix. `Pending`, for example, means checking that the cluster has room for the extra pod, while `CreateContainerConfigError` means checking the Secret named by `tunnel.connectTokenSecret`. `Init:Error`, `Init:CrashLoopBackOff`, `Init:0/1`, `CrashLoopBackOff`, and `Running` but not Ready each have their own fix too.